**Our event planners keep shuffling talk times. I figured an MCP resource is a snapshot taken once, so won't people end up attaching a stale agenda?**

It isn't a snapshot. A resource, meaning data that an MCP server offers for people to attach to a message, comes from a function, and that function runs every time someone attaches the resource. Have it fetch the agenda from the system that keeps it, such as your booking system, and each person who attaches it gets the latest version. Suppose the planners move the design talk from 10:30 to 11:00 in the booking system. The next person who attaches the agenda in Claude Code gives Claude the 11:00 time.